**What are the ways to talk to Claude Code from Python?**

*I'm brand new to the Python Agent SDK. I see some examples calling a function and others using a class. Are these two different libraries?*

They belong to the same library. The Python Agent SDK offers two ways to interact with Claude Code, and each has its own use case. One is the `query()` function, which is meant for one-off tasks, such as asking Claude to create a Python web server and printing the messages that come back. The other is the `ClaudeSDKClient` class, which is meant for continuous conversations. A quick test: if your program has a single job to hand over, reach for `query()`, and if it carries on a back-and-forth, use `ClaudeSDKClient`.